In Anthropic's MCP tunnel Helm chart (Claude Platform research preview), `gateway.config.tunnel_domain` is required whenever `setup.enabled` is false. Its value is the domain recorded from the tunnel's detail page in the Claude Console. When `setup.enabled` is true, the chart reads the domain from the Secret and injects it as a `-tunnel-domain` flag instead.

```yaml
setup:
  enabled: false

gateway:
  config:
    tunnel_domain: YOUR_TUNNEL_DOMAIN_HERE
```